**Which Secrets remain after replacing your own MCP tunnel CA on Helm**

Once the old certificate authority (CA) of a Claude Enterprise MCP tunnel is revoked, a Helm install where you supplied the CA and key still holds leftover Kubernetes Secrets. Keep the one called `mcp-tunnel` and the one that `certificates.caSecret` points to. Get rid of the old CA's Secret, identified by the name in your records. If repeating a step produced a new Secret that went unused, remove that as well. Do this cleanup in every cluster; it is the step named "Delete the old CA's Secret on Helm", and it closes the procedure.